**Q: Does the lead generation audit in WordPress Lead Generation & CRO - Automations.app only suit SaaS companies chasing demo bookings? That was my impression.**

It is broader than that. The `wordpress-lead-generation-audit` skill, in the WordPress Lead Generation & CRO - Automations.app plugin in the Claude marketplace, audits a WordPress service, SaaS or publisher URL. It diagnoses why that URL is not getting quote requests, demo bookings or subscribers, so demo bookings are only one of three outcomes it examines.

The input has two conditions: the URL is exact, and it is public. From there the skill ranks conversion friction, meaning the obstacles that keep visitors from acting, and it bases that ranking on page evidence.